Consider a PHP support bot whose system prompt holds instructions followed by a product manual. To use Claude API prompt caching for that prompt, the code writes it as text blocks in plain PHP arrays, the idiomatic style with camelCase keys, and marks the final block. The marker in the Anthropic PHP SDK is `cacheControl`, set to `['type' => 'ephemeral']`.

```php
$message = $client->messages->create(
    model: 'claude-opus-5-6',
    maxTokens: 16000,
    system: [
        ['type' => 'text', 'text' => $instructions],
        ['type' => 'text', 'text' => $manual, 'cacheControl' => ['type' => 'ephemeral']],
    ],
    messages: [['role' => 'user', 'content' => 'How do I reset the device?']],
);
```